The law-student `cold-start-interview` skill in Anthropic's claude-for-legal repository looks for a company profile shared among the legal plugins:

```
~/.claude/plugins/config/claude-for-legal/company-profile.md
```

If the file exists, the skill shows a one-line summary, and the company questions are skipped once the user confirms it. If it does not exist, the skill asks those questions and writes the profile following the template `references/company-profile-template.md`, so that the other legal plugins can read it and skip them.